A helical de novo design that lacks tryptophan and tyrosine cannot be measured by A280, which makes it one of three problems worth catching in the first design round. The other two are Asn and Asp motifs in the interface that are prone to deamidation, and alanine-rich stretches that sequence scales read as hydrophobic. This list, along with computed descriptor ranges for a public reference panel of small-protein drugs, is in §2 of `backtests.md` from Anthropic's Binder Gauntlet skill.